**The Claude Tag workspace resource in Terraform wants an `slws_` ID and all I have is what Slack gives me. Must I hunt it down by hand?**

Terraform can look it up. The data source `anthropic_beta_claude_tag_slack_workspace` has a `find_one_by` argument that finds the `slws_` Claude Tag ID from Slack's own IDs. For a channel, the same argument on the data source `anthropic_beta_claude_tag_slack_channel` finds the `slch_` ID.

`find_one_by` belongs to those single-item data sources. The plural ones serve a different purpose: `anthropic_beta_claude_tag_slack_workspaces` lists your workspaces that are set up, and `anthropic_beta_claude_tag_slack_channels` lists the channels that are set up in a workspace. The Terraform Registry pages for `anthropics/anthropic` cover the provider. The Claude Tag API is in beta, for Claude Enterprise organizations only.